**Matching a tool call to its result**

When the assistant searches tickets and then answers, the call, the tool's output and the closing text can all sit in the `content` of one assistant message. A shared ID, here `toolu_01Abc`, links the first two. The call's arguments are a string of encoded JSON, and `integration_name` and `mcp_server_url` show which integration and MCP server supply the tool:

```json
{
  "type": "tool_use",
  "id": "toolu_01Abc",
  "name": "search_tickets",
  "input": "{\"query\":\"dashboard\",\"status\":\"open\"}",
  "truncated": false,
  "integration_name": "Example Integration",
  "mcp_server_url": "https://mcp.example.com"
}
```

In the Get chat messages response of Anthropic's Compliance API, the output block has type `tool_result` and repeats that ID in `tool_use_id`, and a `text` block follows it.